Mei's team now gets its customer-facing incident reviews drafted in Claude Cowork, but she still writes three other things by hand after every outage: the internal look-back for staff, the public status notices and a summary of credits owed under service-level agreements (SLAs).

The Claude Cowork approach behind the customer review also covers internal retros, status-page updates and SLA-credit summaries. For the customer review, Mei connected her tools, gave Claude a working folder, wrote a prompt, told Claude her rules and saved the result with this request:

```
Make what we've done in this task so far into a skill called /incident-review.
```

She can follow that path for each of the three remaining documents. Each one becomes a skill, a saved task carrying her standards, that her team runs the same way.